To change the default model, custom instructions, access or the places where Claude Tag may operate in Slack, each set per scope, an Owner goes to Organization settings › Products. Every channel's `How Claude participates` choice can be set there too. On an Enterprise plan, a Claude Tag admin (a member whose custom role has the `Claude Tag Admin` permission) can handle most of these settings. This surface is the Claude Tag admin page.